The effort curve for Claude Opus 5.5 on Anthropic's SWE-bench Pro subset, a coding test checked by automated tests, has four measured points. Effort governs thinking, tool calling, and self-verification.

| Effort | Tasks solved | Cost per task |
| --- | --- | --- |
| `low` | 87.4% | $0.11 USD |
| `medium` (default) | 92.8% | $0.21 USD |
| `high` | 95.3% | $0.29 USD |
| `xhigh` | 96.7% (a single run) | $0.74 USD |

Costs are per task, not per solved task. The first three scores pool two runs each, and subset scores are not comparable to the public leaderboard.